**`New`, `Get`, `Update` and `Archive` on `client.Beta.Bedrock.MemoryStores`**

`client.Beta.Bedrock.MemoryStores` is the beta resource for memory stores in the Anthropic Go SDK's Bedrock namespace. Four of its methods return `*anthropic.BetaManagedAgentsBedrockMemoryStore`. `New` calls POST /v1/memory_stores, `Get` calls GET /v1/memory_stores/{memory_store_id}, `Update` calls POST /v1/memory_stores/{memory_store_id}, and `Archive` calls POST /v1/memory_stores/{memory_store_id}/archive. The last three take a `memoryStoreID` string.

```go
client.Beta.Bedrock.MemoryStores.New(ctx context.Context, params anthropic.BetaBedrockMemoryStoreNewParams) (*anthropic.BetaManagedAgentsBedrockMemoryStore, error)
client.Beta.Bedrock.MemoryStores.Get(ctx context.Context, memoryStoreID string, query anthropic.BetaBedrockMemoryStoreGetParams) (*anthropic.BetaManagedAgentsBedrockMemoryStore, error)
client.Beta.Bedrock.MemoryStores.Update(ctx context.Context, memoryStoreID string, params anthropic.BetaBedrockMemoryStoreUpdateParams) (*anthropic.BetaManagedAgentsBedrockMemoryStore, error)
client.Beta.Bedrock.MemoryStores.Archive(ctx context.Context, memoryStoreID string, body anthropic.BetaBedrockMemoryStoreArchiveParams) (*anthropic.BetaManagedAgentsBedrockMemoryStore, error)
```